The hypothesis testing framework in the statistical-analysis skill of Anthropic's Data Analyst plugin runs in five steps. The null hypothesis, H0, says there is no difference and is the default assumption. The alternative hypothesis, H1, says there is a difference. A significance level, alpha, is chosen, typically 0.05, which means a 5% chance of a false positive. A test statistic and p-value are then computed. Finally, if p < alpha, H0 is rejected, which counts as evidence of a real difference.